**Is there a separate endpoint for each kind of input to a session?**

*Claude Managed Agents, Python SDK. Messages, interrupts, tool approvals: one route each, or what?*

They share one route. Everything your application sends to a Managed Agents session is an event, and events go to `POST /v1/sessions/{id}/events`. The Python equivalent is `client.beta.sessions.events.send`, which takes the session ID and an `events` list. Each object in the list carries a `type` that says what kind of event it is:

```python
client.beta.sessions.events.send(
    session.id,
    events=[
        {
            "type": "system.message",
            "content": [
                {"type": "text", "text": "Keep replies under five sentences."},
            ],
        },
    ],
)
```

This example uses `system.message`, which only certain primary models accept. An interrupt or an approval goes through the same call with its own `type`, such as `user.interrupt` or `user.tool_confirmation`.